After a reorganization at a payments startup, the team called Engineering becomes Platform Engineering. The developer's sync script for Claude Enterprise would handle this by deleting the old team, creating a new one and adding everyone again.

An update request avoids that rebuild. The Admin API endpoint `POST /v1/organizations/rbac_groups/{rbac_group_id}` renames a group, and it needs an Enterprise Admin API key with the `write:rbac_groups` scope. In the Python SDK's beta namespace, the method is `update`:

```python
client = anthropic.Anthropic()

group = client.beta.organization.rbac_groups.update(
    "rbac_group_01UvWxYzAbCdEfGhIjKlMn", name="Platform Engineering"
)
print(group.name)
```

`name` is the only field this endpoint can change, so the script cannot use it to alter roles or membership. It works on groups the enterprise created directly. Renaming a group provisioned by an identity provider (`source_type: "scim"`) returns 400.